**When a symlink hides a protected destination from a Claude Code write**

A write may name an ordinary-looking path and still land, by way of a symlink, on a location that Claude Code protects. In that case the user is prompted wherever the classifier, which reviews actions in auto mode, would otherwise have received the write. Apart from that substitution, the result is whatever the current permission mode prescribes for such locations, which Claude Code calls protected paths.